To quote a fixed price to a client, freelance developer Ines needs to know what a tool that turns meeting transcripts into action lists will cost to run on the Claude API. Her draft assumes a flat fee per request, yet the transcripts going in are long and the lists coming out are short.

Claude API pricing is stated per million tokens, with one figure for input and another for output. A per-request guess therefore hides the split that matters for her tool. The current figures are on the Pricing page:

```
https://platform.claude.com/docs/en/about-claude/pricing.md
```

Ines estimates the input tokens and the output tokens for a typical month, divides each total by one million, multiplies each result by the matching rate from the page, and adds the two amounts together.